**My users table has three Claude refresh tokens for one person. Which should I keep, and which one do I revoke with?**

The newest one, in both cases. With signing in with Claude (currently a Beta Service), each repeat sign-in in which the user approves offline access ends the tokens issued earlier, so refresh tokens saved from previous sign-ins are of no use to you. Store a single refresh token per user and overwrite it whenever a newer one arrives.

To unlink the user, meaning to end the sign-in connection that links your app to their Claude account, send that same newest refresh token as the `token` value to the revocation endpoint, `https://auth.claude.com/v1/oauth/revoke`, together with your client ID and client authentication.